Staff at a comic book marketplace poll their pricing agent's session and relax whenever the status reads `running`. One evening the status stays that way, yet the agent has stopped producing anything.

That status is weak evidence in a Claude Managed Agents session (beta, header `managed-agents-2026-04-01`) with async tools. Under this setting the agent makes tool calls from short scripts that it writes. After a model refusal or an error, the agent can stop while those scripts stay open, and the open scripts can keep the session `running`.

The client has to handle this case and can't treat the status as proof of activity. Besides `stop_reason`, it should read `stop_details` on idle events (`stopDetails` in Java and PHP, `StopDetails` in C# and Go) and read `session.error` events to detect a refusal or a failed turn.